**Skill and plugin text in exported scan results**

Quoted text from a skill or plugin can reach an organization's telemetry collector from Claude Desktop on third-party (3P) although `otlpContentCapture`, the content capture setting, is off. It arrives in the summaries of scan result records, which the export includes once skill scanning is turned on. The records for skill scans are named `custom3p_skill_scan_completed`. Uploaded plugins get `custom3p_plugin_scan_completed` records in Claude Desktop 20.10192.0 or later.